**If my outcome description spells out that the agent should delete old build files, does the `auto` evaluator take that into account?**

It does. In Claude Managed Agents, the `auto` permission policy has the server evaluate each tool call, treating session content as material to assess and not as instructions to follow. Two places count as your intent: text posted in `user.message` events and the description of a `user.define_outcome` event. End-user text that you relay in either place counts the same way.

Such text can lead the server to allow a call that it would otherwise deny, so your description may affect how the deletion is judged. It guarantees nothing, though, because some calls are evaluated as high-risk regardless of what you wrote.